**Fields of `claude_skill_security_scan_override_updated`**

In the Claude compliance activity feed (`GET /v1/compliance/activities`), `claude_skill_security_scan_override_updated` records an administrator's allowance of a skill version despite its scan verdict, or the revocation of it. It carries:

- `action`: "allowed", "revoked" or "unspecified"
- `revocation_reason`: "admin", "superseded" or "unspecified"
- `scan_id`
- `skill_version`: the version the decision applies to, as the security scan reported it

Optional fields include `allowed_at`, `allowed_by_user_id`, `scan`, `skill_name` (the SKILL.md name) and `skill_id`, which is null when the identifier could not be looked up. Skills that work as plugins are logged as `claude_plugin_security_scan_override_updated`.